**Q: I believe claude-md-improver has a final check before it finishes a CLAUDE.md update, including that commands really work. True?**

True. The claude-md-improver skill, in Anthropic's CLAUDE.md Management plugin, ends its update guidelines with a validation checklist that Claude is to go through before finalizing an update. It has six items:

```markdown
- [ ] Each addition is project-specific
- [ ] No generic advice or obvious info
- [ ] Commands are tested and work
- [ ] File paths are accurate
- [ ] Would a new Claude session find this helpful?
- [ ] Is this the most concise way to express the info?
```

Tested, working commands are the third item. The others cover project-specific content, the absence of generic or obvious material, accurate file paths, usefulness to a new Claude session, and concise wording.